**My weekly report should count how many notes our agent added, edited and removed in its memory store. Can the Managed Agents API separate those for me, removals included?**

Yes. Every memory version, the immutable snapshot that Claude Managed Agents records per mutation, has an `operation` field whose value is `created`, `modified` or `deleted`. Those three match your report's columns, and deletions are recorded just as writes are.

ListMemoryVersions takes `operation` as a filter, so you can request one kind of change at a time:

```
GET /v1/memory_stores/{memory_store_id}/memory_versions?operation=deleted
```

Repeat with `created` and `modified`, and add `created_at_gte` and `created_at_lte` to limit the results to the week. This is a beta memory store endpoint, so raw requests use `anthropic-beta: agent-memory-2026-07-22`.